# Design note: showing web search citations in an app built on the Claude API

**Context.** A question-answering app uses the web search tool through the Claude Messages API and shows answers to end users.

**What arrives.** Web search has citations permanently enabled. They sit in the `citations` list of a `text` block:

```json
{
  "type": "web_search_result_location",
  "url": "https://en.wikipedia.org/wiki/Claude_Shannon",
  "title": "Claude Shannon - Wikipedia",
  "encrypted_index": "Eo8BCioIAhgBIiQyYjQ0OWJmZi1lNm..",
  "cited_text": "Claude Elwood Shannon (April 30, 1916 – February 24, 2001) was an American mathematician, electrical engineer, computer scientist, cryptographer and i..."
}
```

**Rendering.** The interface shows `title` as a link to `url` and uses `cited_text` as a preview. That excerpt is limited to 150 characters, so the preview area can be sized for it.

**Display rule.** Output that goes straight to end users must include citations to the original pages, so the chat view always renders them. A planned digest view reprocesses answers and merges them with the app's own material. For modified output like that, citations are to be displayed as appropriate, based on consultation with the legal team.

**Token accounting.** Three citation fields, `cited_text`, `title` and `url`, are left out of both input and output token usage. Their length does not raise the reported token counts.

**Storage.** The app keeps the raw assistant content blocks apart from its rendered text. Follow-up requests must return those blocks exactly as received, with each citation's `encrypted_index` and each search result's `encrypted_content`. The API decrypts `encrypted_content` to rebuild the search results in Claude's context, and it returns a 400 validation error if that value is absent or edited.